**Getting an overview of files on the Claude API**

A developer who wants to see which files exist, with their names, types and sizes, sends a `GET` request to `/v1/files` on the Claude API. The answer holds a `data` array whose entries are FileMetadata objects, one per file, and next to it a cursor called `next_page` for continuing through further results. This operation is named List Files. A successful response looks like this:

```json
{
  "data": [
    {
      "id": "file_011CNha8iCJcU1wXNR6q4V8w",
      "created_at": "2025-04-15T18:37:24.100435Z",
      "filename": "document.pdf",
      "mime_type": "application/pdf",
      "size_bytes": 102400,
      "type": "file",
      "downloadable": false,
      "expires_at": "2025-05-15T18:37:24.100435Z"
    }
  ],
  "next_page": "next_page"
}
```